A quality reviewer at a contract research firm once received a merged document that stopped mid-paragraph, and she now asks whether anyone reads a protocol after its parts are stitched together. Anthropic's clinical-trial-protocol skill, in the healthcare plugin of anthropics/healthcare, includes that check. After concatenation it tells Claude to read `protocol_complete.md` and verify four things: the file is readable, it contains all 12 section headers, no content is missing or truncated, and proper markdown formatting is preserved. The headers run from `# 1. STATEMENT OF COMPLIANCE` to `# 12. REFERENCES`. If verification finds problems, the skill shows a warning that the file was created but may be incomplete, lists the issues detected, and asks the user to verify manually that all 12 sections are present.